`--session <n>` is an option of the bar-prep-questions skill in the law-student plugin of Anthropic's claude-for-legal repository. It runs a focused session of N questions on one specific subject and tracks how the student performs. Results are written back to `study-plan.yaml` under the `session_history` key so that the study plan adapts. Phrasing that can trigger it includes "let's do 5 questions on Contracts", "run me 10 Evidence questions" and "/law-student:session Evidence 10".